Human review and approval come before three events: work being sent to a client, work being filed, and work being acted on. Readers looking at examples of Claude in investment work should take that step as given in each case Anthropic outlines, because it is the stated assumption behind every example in the guide "The AI Investment Firm".